# Decision Guide: A Tiered Lesson or a Formative Check?

Two of the agent skills in the GitHub repository anthropics/k12-teacher-skills address students who are at different points in their learning. The questions below help a teacher pick between them.

**Is there a lesson in hand that has to serve students at several levels?**
Choose `k12-lesson-differentiation`. It takes an existing lesson and adapts it into tiered versions: one below proficiency level, one at it and one above it. The core content stays consistent across the tiers.

**Does the lesson need adjusting for particular students?**
The same skill applies, because `k12-lesson-differentiation` also adapts a lesson for specific student needs.

**Is the goal to find out what students understand about a math standard?**
Choose `k12-check-for-understanding`. It builds a short formative check, between 1 and 3 items long, for a math standard. The distractors (the wrong answer options) come from documented misconceptions.

**Is help needed in deciding what to do with student answers?**
That is also part of `k12-check-for-understanding`. The check comes with a teacher guide that routes each response to a next step.

**Is the subject something other than math?**
The check-for-understanding skill is described as building checks for a math standard, while the description of the differentiation skill names no subject.

**Does either skill have to be installed first?**
That depends on where the teacher works. On a Claude for Teachers account, both are already installed, with nothing extra to add. In other places, the plugin or the skills must be loaded manually.